While preparing a patch for the Anthropic Terraform provider, a computer science student named Hye-jin finds a helper function written by someone else that does what she needs. She did not write it and wonders whether she can send it in.

She can, on the terms of section 7, "Third-Party Work," of the Individual Contributor License Agreement v2.2 (`CLA.md` in `anthropics/terraform-provider-anthropic`). The agreement has contributors represent that each Contribution is their original creation, so other people's work follows a different path. Hye-jin submits the function to Anthropic, PBC separately from any Contribution of her own. She identifies the complete details of its source and of any license or other restriction she is personally aware of, including but not limited to related patents, trademarks and license agreements. She also marks the work conspicuously with these words:

```
Submitted on behalf of a third-party: [named here]
```